A shell script using cURL, a terminal session running the `ant` CLI, and an application built on an Anthropic client SDK can all reach Claude models at endpoints native to Azure, authenticating the Azure-native way. Features like the 1M-token context window are offered on this route too. The offering that provides this access path is called Claude in Microsoft Foundry, and the developer picks whichever of the three calling methods suits the project.